**Self-test: system messages inside `messages` (Claude Messages API)**

A mid-conversation system message is a `role: "system"` entry appended to the `messages` array. Assume `claude-opus-5-6` unless another model is named.

**1. A harness writes the remaining token budget into the top-level `system` field each turn. What does it lose?**
Cache hits on the system prompt and all cached messages behind it. The prefix is hashed as `tools`, `system`, `messages`, so any change to `system` produces a new hash.

**2. Where should a low-budget warning go instead?**
In a mid-conversation system message. The same holds for other state that the application observes (changed files, a toggled auto-approve setting) and for fast-changing authoritative context such as deadlines, freshness notes and tool availability.

**3. A user comments while tools are still running. How is the comment delivered on `claude-opus-5-6`, and on Claude Sonnet 5.5?**
On `claude-opus-5-6`, as a system message after the next tool result, so the comment joins the current work. On Claude Sonnet 5.5, and on Claude Haiku 5.5, as a `text` block after the final `tool_result` in the same `user` message.

**4. A mode lets the agent start multiagent workflows without asking each time. Which messages does it need?**
A system message granting standing consent, short refreshers every several turns, and an exit notice when the mode ends.

**5. An MCP server was added mid-conversation (beta). How does the next request avoid another tool-list fetch?**
It returns the assistant message unchanged, with its `mcp_tool_listing` block, and still sends `inline-tools-2026-09-15` and the `mcp-client` header. Pinning the server's tool list lets you set the list yourself.